Lacuna Research gives Claude three ways to find researchers in machine learning and AI. Claude can find the people working on a topic, the people at an institution, or the people publishing at a venue. The connector's listing on the Claude marketplace reports that the underlying Lacuna knowledge graph covers 215,000 authors and 6,200 venues.